**`roles/claude.user` vs. `roles/claude.viewer`: where do I check before granting one?**

Go to https://platform.claude.com/docs/en/api/claude-models-on-google-cloud-anthropic-managed-iam-permissions. That reference is the place to look up the IAM permissions and roles that apply to Claude Models on Google Cloud (Anthropic managed), where Anthropic runs the Claude API and you reach it through your Google Cloud project. The two roles you named belong to this offering, along with a third, `roles/claude.admin`.

Keep in mind that access to each Google Cloud offering is granted separately. The other one, Claude Models on Google Cloud (Google managed), uses Agent Platform IAM roles, so granting one of the `roles/claude.*` roles gives access to the Anthropic managed offering and not to the Google managed one.